**Get Bundle Plugins and Update Bundle Plugins (Claude Tag)**

Get Bundle Plugins returns the identifiers of the Plugins that a Claude Tag Bundle holds, and Update Bundle Plugins replaces them. Both are in Anthropic's beta Organization API and share one path.

```
GET  /v1/organizations/claude_tag/bundles/{bundle_id}/plugins
POST /v1/organizations/claude_tag/bundles/{bundle_id}/plugins
```

In the update, `plugin_ids` replaces the whole list. Null or an empty list clears it, and leaving `plugin_ids` out changes nothing. Every Plugin that the update adds must be available to the organization, while a Plugin the Bundle already holds can always be kept.